Plugin authors who want to know whether their plugin supports claude.ai chat, Cowork, or Claude Code can see the answer while submitting to the Claude directory, since the portal displays the supported surfaces ahead of submission. If the plugin's `hooks/hooks.json` names code under `modules`, that code is called a mod, and Claude Code is the surface the directory lists it for.